**Q: The Zoom plugin in Anthropic's knowledge-work-plugins repo has a RUNBOOK.md in its rest-api skill folder. I take it every skill has to ship one of those?**

No. That file, `skills/rest-api/RUNBOOK.md` in the partner-built Zoom plugin, says itself that it is a recommended operational convention and not a required skill file. The standard entrypoint for an agent skill is `SKILL.md`, which also serves as a navigation convention for larger skill docs.

The runbook is titled "REST API 5-Minute Preflight Runbook". It is meant to be used before deep debugging, so that common Zoom REST API integration failures are caught fast.